**Q: How do I tell when a Claude Code conversation has outgrown the context window? And did the error messages around size get any clearer?**

Version 2.1.216 of Claude Code made three changes here. The `/context` command began showing an explicit warning when the conversation exceeds the context window. A failed `/compact` began displaying as an error. The third change concerns diffs rather than conversations: the error that `/ultrareview` gives when a diff is too large was improved to show the configured limits, the measured diff size and the largest contributing files. With those three pieces of information you can compare the diff against the limit and see which files add the most to it.